Swapping the first two numbers of a schedule changes its meaning: `"0 20 * * *"` is 8:00 PM every day, whereas `"20 0 * * *"` is twenty minutes past midnight. The reason is the standard POSIX cron order, `minute hour day-of-month month day-of-week`, which Claude Managed Agents (beta) uses for the `expression` of a scheduled deployment, a recurring trigger for agent sessions. Which clock those numbers refer to depends on `timezone`, written as an IANA name like `"America/New_York"` or `"America/Los_Angeles"`.